Subagent tools are the tools through which Claude hands part of a task to a specialized helper agent. In subagent orchestration they are the developer's main contribution: make them available and describe them well in the tool definitions. Claude's latest models (Anthropic's prompting guidance covers Claude 4.6 and later models and Claude Haiku 4.5) recognize when a task would benefit from delegation and delegate proactively, so the prompt needs no explicit order to do it. One caution applies: Claude Opus 4.6 can overuse subagents, so watch how often it spawns them.